**Q: We run Infor LN. Claude for Manufacturing supports Infor, so we're covered, yes?**

Not by a supported connector. The Claude for Manufacturing plugin supports Infor M3 only, and M3 is a different product from both Infor LN and Infor CloudSuite Industrial. That is why the `onboarding` skill has Claude ask which one you mean if you say just "Infor". LN and CloudSuite Industrial are treated as named systems, like any other product without a supported connector: the name is accepted, the data runs on exports for now, and connector options are looked at in Step 12, at the end of setup.